**Worked example: investigating a database cost spike on Pelanor**

Anthropic's case study of Pelanor, a cloud cost (FinOps) platform that uses Claude, illustrates the product with one question: "why did our database costs spike 40% last Tuesday?"

*Why the question is hard.* By the case study's account, companies spend millions on shared databases, Kubernetes clusters and AI workloads without being able to tell which team, product or customer is responsible. A traditional FinOps tool shows a billing summary and cannot connect a spike to the feature launch or customer surge that caused it.

*What Pelanor supplies.* The platform maps how infrastructure costs relate to business activities, tying spending to applications, features, teams and even individual users. Pelanor built it this way so that Claude becomes an expert in each customer's own cloud environment.

*How the answer is reached.* On Pelanor's platform, Claude can do the following:

1. Trace the increase through specific microservices.
2. Identify the code changes that triggered it.
3. Find the engineer responsible.

The user can then go deeper with follow-up questions in the same conversation.

*Who gains from such conversations.* The case study names three groups. Engineers see the real cost impact of their code, finance teams attribute costs to specific business outcomes, and executives make informed decisions about infrastructure investments.